# Lecture Notes: What Replaces the Session Loop for Scheduled Agents

An interactive application on Claude Managed Agents streams each session and reacts to its events. A scheduled agent has no per-run kickoff to send and no such loop. Its work divides differently.

## Creation moves into setup

The deployment, the resource that carries the schedule, is made once, by one of three routes:

1. `ant apply` with `deployments/<name>.md`, which points to the agent and environment by path, or to a reused environment by its `env_...` ID.
2. The SDK's `deployments.create()` with `schedule`, `initial_events` and `async_tools`, after the agent and environment IDs exist.
3. Raw `POST /v1/deployments` with the `managed-agents-2026-04-01` beta header, for installed versions that predate deployments, which are newer than the rest of Managed Agents. `ant beta:deployments --help` and, in Python, `hasattr(client.beta, "deployments")` reveal support.

## Four small pieces of code remain

**Trigger.** `POST /v1/deployments/{id}/run` starts a run immediately. It spares the wait for the first firing and doubles as the smoke test.

**Fetch helper.** The newest `deployment_runs` entry gives a `session_id`, which leads to the Console URL and to the artifacts through `files.list(scope_id=session_id)`.

**Webhook handler.** A tool call whose `evaluated_permission` is `ask` pauses until a `user.tool_confirmation` arrives. Since no client is listening, that pause has no end by default. A handler for `session.status_idled`, registered by URL in Console, lists the session's events and answers each paused call. Its answer is a denial unless the user has stated a rule.

**Timer.** With async tools enabled, the webhook might never come. A periodic job therefore lists the events of sessions in the `running` state, and each call is answered only once.